# Comparison: Single-Agent and Multi-Agent Systems

Anthropic's guide "Building Effective AI Agents" describes two broad designs, which differ in structure, in how they run work in parallel and in the problems they suit.

**Structure.** A single agent is one AI model that plans, acts with tools, observes the results and adjusts. A multi-agent system breaks a task apart, distributes the pieces among specialized agents that often hold distinct expertise, and synthesizes their outputs into a coherent response. It is meant for problems beyond a single generalist system.

**Open-ended problems.** Both designs are recommended for them. The guide says single agents excel when the way forward is unclear from the start, since the step count and the obstacles cannot be known in advance. It favors multiple agents when such a problem also demands flexibility to pivot or explore tangential connections as an investigation unfolds.

**Parallel work.** One agent can parallelize its tools. In the guide's illustrative research example, which names no model version, Claude sees that external research does not initially depend on internal data and uses native parallel tool calling to run web search and SQL database tools concurrently through the Model Context Protocol (MCP), cutting total response time significantly. Broad queries that pursue several independent directions at once are a multi-agent case. On complex tasks of that kind, internal Anthropic research showed multi-agent systems outperforming single-agent ones by 90.2%.

**Breadth of expertise.** The guide cites research that single agents fall off sharply with two or more distractor domains, and it recommends multiple agents when the expertise needed would overwhelm a generalist. It calls them particularly effective for complex research, analysis spanning multiple disciplines and sustained autonomous operation across diverse knowledge domains.